**Can Anthropic support just switch off our IP allowlist for us? Seems faster than chasing people down.**

Support can turn it off, but that is the final step of lockout recovery, meant for when no admin or owner can reach the allowlist settings page. In a Claude Enterprise organization, "admin or owner" means an owner or primary owner, since admins there can't change the list. Try the other routes first: reconnect from a listed network, have an admin or owner on a listed network add your address, or fix the list remotely if the "access this settings page from any IP address" checkbox is selected. When none of those works, contact Anthropic support at https://support.claude.com and ask for the allowlist to be turned off. IP allowlisting is in beta.